A tools developer's wrapper logs only the HTTP status when it fails to disable a rule linking an outside OIDC identity to Anthropic. The log says 403 and nothing more, so she can't tell one refusal from another.

The Claude API's Archive Federation Rule endpoint, `POST /v1/organizations/federation_rules/{federation_rule_id}/archive`, has one error code of its own: `sandbox_egress_restricted`, returned with HTTP status 403. The code appears in the response body at `error.details.error_code`, so her wrapper should parse the body and log that field alongside the status. A match on `sandbox_egress_restricted` identifies this specific error. The endpoint can also return the general HTTP errors that any Claude API method may produce, so the wrapper still needs a path for failures that don't carry this code.